A customer-managed key is an encryption key that you create in AWS KMS and then let Anthropic use for an Enterprise Frontier Safeguards (EFS, beta) workspace on Claude Platform on AWS. It must be created in the same region as the workspace. After creating it, register it with Anthropic under **Encryption keys** on the Claude Console's Data retention page. The workspace has to exist before you start, because Anthropic's sample key policy calls for that workspace's compartment ID.